**Comparing the Two Skills in the ORTEX Plugin for Claude**

Three components ship with the ORTEX plugin for Claude. One is a connector named Ortex, which connects to mcp.ortex.com. The other two are skills, `get-started` and `ortex-short-analysis`, and each is meant for a different kind of request.

| | `get-started` | `ortex-short-analysis` |
|---|---|---|
| Purpose | It introduces the ORTEX plugin. | It provides a methodology for reading short-selling signals with ORTEX data. |
| Subject matter | It covers what ORTEX can do, what data is available and how to begin. | It covers short interest, short-squeeze risk, cost-to-borrow and securities-lending signals. |
| A situation it is meant for | The user has just added ORTEX. | The user asks how heavily a stock is shorted. |

The dividing line is whether a question concerns the plugin itself or a stock. Someone who asks what data ORTEX offers is asking about the tool, which is the territory of `get-started`. The same skill is intended for questions about what ORTEX can do and how to start using it.

Someone who asks how heavily a particular stock is shorted is asking about short interest, and `ortex-short-analysis` is intended for that case. The plugin's marketplace listing says that its bundled analyst skill shows Claude how to read short-selling signals together.